**Half of the update went live**

In one Terraform apply, a brewery-tour company changed its itinerary agent's system prompt and also edited the style-guide files that the agent uses. The configuration gives no version numbers anywhere, and the developer expected both edits to reach the deployed agent.

An omitted `version` means different things in the Anthropic Terraform provider:

| Where `version` is omitted | Result |
| --- | --- |
| A skill (a published folder of files) listed in an agent's `skills` argument | The agent uses the skill's latest version. |
| The `agent` argument of `anthropic_beta_deployment` | The deployment stays on its version when the agent gets a new one. |

The prompt edit published a new agent version that the deployment didn't take. To have the deployment follow the agent, reference the version:

```hcl
agent = { agent = { id = anthropic_beta_agent.guide.id, version = anthropic_beta_agent.guide.version } }
```